**Light and dark Claude button colors**

The Claude button, which starts sign-in or Linked billing in Claude Platform OAuth (beta), comes in a light and a dark variant, each with fixed colors. A developer chooses the variant but may not change the values within it.

| Part | Light button | Dark button |
| --- | --- | --- |
| Background | `#FFFFFF` | `#141413` |
| Text | `#141413` | `#FAF9F5` |
| Border | `#87867F` | `#73726C` |
| Background on hover | `#F5F4ED` | `#262624` |